# Questions about headersHelper commands in a repository's Claude Code settings

A `headersHelper` is a command that supplies HTTP headers for plugin marketplace downloads in Claude Code v2.1.238 or later. These answers cover commands declared in the settings files of a project folder.

**I committed a marketplace `url` source with a helper to `.claude/settings.json`. When does it run for a teammate?**
It runs after the teammate accepts the workspace trust dialog for that folder. The same condition applies to `.claude/settings.local.json`.

**My teammate already trusts `~/work`, and the repository is inside it. Is that enough?**
No. Trust granted to a parent folder doesn't count, and the dialog must be accepted for the folder itself.

**Does running Claude Code with `-p`, or through an SDK session, satisfy the requirement?**
It doesn't. Neither kind of session counts as accepting the dialog.

**What if the helper is on an inline plugin entry, a plugin entry written in the settings file?**
Claude Code applies the gate it would apply to a marketplace-level command in that file, which is folder trust for project settings or settings approval where that is required. On top of that, every install or update of the plugin follows the usual rules for accepting an entry's `headersHelper` command.

**We keep shared settings in a directory that we attach with `--add-dir`. Will a helper there work?**
It won't. A command in an `--add-dir` directory's settings is ignored, whether it sits on a `url` source or on an inline plugin entry. Claude Code still sends the `headers` written in that file, but nothing generated by the command.